An environment that already exists can be brought under Terraform management with the Anthropic Terraform provider by importing it. Two pieces of information are needed: the environment's identifier, and the address of the `anthropic_beta_environment` resource that will represent it. With the sample resource name `example_beta_environment` and a placeholder standing in for the identifier, the `terraform import` command reads:

```shell
terraform import anthropic_beta_environment.example_beta_environment '<environment_id>'
```